To keep stored conversations small, a bike-fitting advisor built on the Claude API runs a cleanup step that strips thinking blocks from message history. When Claude refuses a request, the app retries on a fallback model with the refusal's fallback credit token, which credits what the first model read from its cache (beta, header `fallback-credit-2026-07-01`). The retry fails:

```text
fallback_credit_token: request body (including render-shaping fields such as tool_choice/thinking) does not match the original refused request
```

The prompts look identical to the developer, but the cleanup step is a likely cause. Code that removes thinking blocks before the retry can make the API report a mismatch. The fix is to send the retry with those blocks restored, or to retry without the token. Both requests should also carry the same betas, since a difference there can produce this message too.